No request to Anthropic is needed when an administrator on Claude Enterprise wants to manage which network addresses the organization allows. Anthropic's changelog entry of November 5, 2026 states that these admins can handle the list themselves, matching the self-serve approach offered in the Claude Console. The feature involved is the IP allowlist, which that entry labels as beta.